# Support Ticket: Empty Output When Reading a Scanned Invoice

**Reported by a developer.** "I send a scanned PDF to `claude-opus-5-6` with `ant messages create` from Anthropic's `ant` CLI. My transform reads the first content block, and I don't get the extracted text."

**Reply.** With `claude-opus-5-6`, the first block of the response can be a thinking block, so position is the wrong selector. Choose the block by its type instead. `--transform` takes a GJSON path that extracts a field from the response, and `-r` prints strings unquoted:

```sh
ant messages create --model claude-opus-5-6 --max-tokens 1024 \
  --message '{role: user, content: [
    {type: document, source: {type: base64, media_type: application/pdf, data: "@./scan.pdf"}},
    {type: text, text: "Extract the text from this scanned document."}
  ]}' \
  --transform 'content.#(type=="text").text' -r
```

**Follow-up 1.** "I never encoded the PDF. Is that a problem?"

No. `--message` is a structured flag, so `"@./scan.pdf"` is a file reference that `ant` replaces with the file's contents, and binary files are converted to base64 automatically. To settle the encoding yourself, use the `@data://` prefix for base64 or the `@file://` prefix for text.

**Follow-up 2.** "My next instruction starts with a handle, `@billing`. Will that be sent as typed?"

Not without an escape. In a structured flag value or a stdin body, a leading `@` names a file to load. Write it as `\@billing`, unquoted or inside single quotes. The same care applies when a body can hold text from someone else: escape a leading `@` in its strings (`\\@` in JSON), or `ant` sends the local file that the text names.